**Prompt review: a brand audit request for Claude Opus 5.5 in Claude Cowork**

The draft under review was written for a Claude Cowork project pointed at a folder of marketing images and brand documents:

```
Check these images for brand problems.
```

**Name the reference files.** The draft never says which documents hold the rules. An audit prompt should identify them, here a brand-guidelines PDF and a text file of required legal copy.

**List what to flag.** "Brand problems" is vague. The prompt should spell out the outdated logo, each off-brand hex color code next to its approved counterpart, and missing or undersized legal copy.

**Define the deliverable.** No grouping or fields are given. Opus 5.5 follows format instructions closely, so stating the groups and the fields per finding returns a structured list instead of paragraphs. A closing count of assets that passed every check belongs in the request too.

**Rank the rules.** The draft treats all deviations alike. When a prompt or the project instructions say which rules are mandatory and which are tolerable, Opus 5.5 weights the findings accordingly, placing legal violations at high priority and near-miss colors lower. The report then arrives in triage order.

The revised prompt applies all four comments:

```
Audit every PNG and JPG in this folder against brand-meridian-2025-q2.pdf and legal-required-copy.txt.

Flag the old 2024 logo, off-brand hex codes (#0052B3 instead of #004B9F, #D4AF37 instead of #C9A961), and missing or undersized legal copy.

Legal copy is non-negotiable. A hex within a few points is acceptable.

Group by violation type (Logo, Color, Legal, Claims). For each one give me filename, issue, guideline value, asset value, and confidence. End with how many assets passed all checks.
```